**Q: New admin here. How much control do I get over Claude Code plugin updates? Is it all or nothing?**

You can set update policy at three levels: per marketplace, for the whole fleet, or per user group through release channels. A marketplace is a catalog that Claude Code installs plugins from, and plugin auto-update runs in the background after startup for the marketplaces that have it turned on.

For one marketplace, set `"autoUpdate": true` or `false` on its managed `extraKnownMarketplaces` entry. For the whole fleet, `DISABLE_AUTOUPDATER` in the managed `env` block turns plugin auto-update off; it also stops Claude Code's own updates and doesn't cover plugins with a `command` source. For release channels, host two marketplaces that point at different refs of the same plugins and give each group its own.